A single invoice can show up twice when a business connects both an accounting ledger and a payment processor. Two records that share the same customer plus amount plus date are treated as one invoice, and the ledger's copy is preferred because it reflects the owner's books. This deduplication step follows a pull from all connected accounts-receivable sources, and it is part of the instructions that invoice-chase, a skill in Anthropic's Small Business plugin, gives to Claude.